**The shape of Claude Academy's course on deploying Claude Enterprise**

Claude Academy offers a course about rolling out Claude Enterprise. Its full title is "Deploying Claude Enterprise with confidence: The five decisions that shape your rollout". The first half of the title names the product, and the second half describes the rollout as the result of five decisions.

The course is divided into seven parts, each a named group of lessons. They run in this order:

1. The plan
2. Structure & Identity
3. Access
4. Governance
5. Spend
6. Visibility
7. Your rollout

The plan opens the course and Your rollout closes it. Five topic parts sit between those two. Structure & Identity comes before Access, Access comes before Governance, and Spend and Visibility follow Governance in that order.

With three lessons, The plan is the longest part by lesson count. Its first lesson, "Five decisions and the frame", picks up the phrase used in the course's subtitle. The second is called "Owners and intake", and the third is "Prerequisites". A learner who follows the course from the start therefore meets these three lessons before reaching any material under Structure & Identity.

When someone preparing a Claude Enterprise deployment asks where the course begins, the answer is "Five decisions and the frame", the first lesson of The plan. When they ask where prerequisites appear, the answer is the third and last lesson of that same opening part.